**New to this. Which part of the Poptin plugin handles an email campaign from start to finish in Claude, and can I send myself a test first?**

Campaign work is handled by the `manage-poptin-email-campaigns` skill in the "Email Marketing & Pop Ups - Poptin" plugin for Claude. It creates, edits and designs Poptin email campaigns, and it reviews launch readiness. Tests are covered too: the skill sends approved tests. For the real campaign, it sends or schedules with confirmation. It also manages campaigns that already exist. Note one boundary on the word "design." The skill designs email campaigns, but its description says to use it for campaign work, not popup design.